**Finding a prompt-cache miss without logging payloads**

Developers who want to know where two Claude API requests diverged can have the server do the comparison instead of storing and diffing JSON bodies themselves. The requests are chained together: each names the response that came before it by its `id`, and the opening request sends `null` because nothing precedes it. No request in the chain should skip the object. This opt-in feature, available where the platform supports it, is cache diagnostics, enabled through the `diagnostics` request object.

```json
// opening request
"diagnostics": {"previous_message_id": null}
// every following request
"diagnostics": {"previous_message_id": "<id of the last response>"}
```